# Design review: funding automation with a Team plan's API credits

**Proposal under review.** An engineering group on a Claude Team plan wants its monthly API credits, the pooled Claude Platform balance that the plan deposits in a linked Claude Console organization, to pay for three things:

1. Scripts that engineers run themselves with `claude -p` and the Claude Agent SDK
2. Jobs started by the Claude Code GitHub Action, using `-p`
3. Two projects, each in its own Console organization, with half the credit apiece

**Item 1: accepted with a condition.** The engineers must authenticate with an API key from the linked organization. Run that way, `claude -p` and the Agent SDK are billed as Agent SDK usage, which the credits cover.

**Item 2: rejected.** Anything the Claude Code GitHub Action starts is counted as Claude Code usage, and the `-p` flag makes no difference. The same holds for runs started from an IDE extension or the Claude desktop app. The budget shouldn't assume credits for these jobs.

**Item 3: needs redesign.** The credits go to exactly one Console organization and can't be split. Both projects have to build in the linked organization if both are to use the credit.

**Risk added by the redesign.** Once the projects share an organization, every holder of an API key there can spend from the one balance. Workspace spend limits, set in the Console, are the way to bound usage per project or per teammate. The review recommends setting them before engineers start running the scripts in item 1.